# Top-level `cache_control`

`cache_control`, when set at the top level of a Claude API request body, automatically applies a cache_control marker to the last cacheable block in that request. The parameter is optional, and its type is `BetaCacheControlEphemeral` or null. It is among the body parameters that the beta `POST /v1/messages/count_tokens` endpoint accepts, which is the endpoint for counting a Message's tokens without creating the Message.